Extensions Track is a SEP type that SEP-2133, the Final Model Context Protocol proposal created 2025-01-21, introduced for creating official extensions. The proposal is filed in the main MCP repository under the standard SEP guidelines and passes through the same review and acceptance process as a Standards Track SEP. The type makes clear that the subject is an extension and not an addition to the core protocol. Each such SEP must identify the Working Group and the Extension Maintainers who will be responsible for the extension.